For months, the makers of a real-estate listing tool have baked a mapping service's token into their sandbox image. They read in the hosted Claude Managed Agents guides that environment variable credentials aren't supported with self-hosted sandboxes, and concluded that they had no alternative.

That statement describes the hosted service. This team runs its own self-hosted Claude Managed Agents server, which does accept environment variable credentials. With one, the sandbox holds only a placeholder, and the real value is put into requests to the hosts that the credential lists.

There is one condition: the server accepts these credentials only with the egress gateway on. The gateway, `cma-egress`, is a proxy in the release archive and is off by default. Once it is on, sandboxes reach the internet only through it, and it connects only to hosts in the server's `egress.allowed_hostnames` setting.